To give a person or a service account access to Claude Models on Google Cloud (Anthropic managed), you grant an IAM role at the level of the Google Cloud project. Three predefined choices exist. The role shown as Claude Admin has the ID `roles/claude.admin`, the one shown as Claude User is `roles/claude.user`, and the one shown as Claude Viewer is `roles/claude.viewer`.